Facing a long vendor manual and a planning meeting tomorrow, a technical project manager at an insurance broker needs a short, prioritized list of what could go wrong so she can assign tickets.

Anthropic's article "How to integrate APIs seamlessly," dated October 27, 2025, suggests a way to get one. First, give Claude the material, either by using the web search feature or by pasting the API documentation into Claude. Then ask for "integration risks ranked by likelihood."

According to the article, Claude identifies patterns in the specifications and highlights specific issues: rate limit thresholds, required headers and field-level nullability, meaning which individual fields can come back empty as null. The article presents this step as transforming specifications into action items, so the team receives concrete tasks in place of a general instruction to handle errors.